Code that parses a listing of federation rules from the Claude API should look for the rules inside an array, not at the top level of the response. That array of FederationRule objects is named `data`. Beside it sits the pagination cursor, `next_page`, which holds a string while more results exist and null otherwise. This two-field shape comes from List Federation Rules, `GET /v1/organizations/federation_rules`, called with an `org:admin` OAuth access token rather than an Admin API key.